**Migrating "is this key in the Default Workspace?" logic**

To answer that question on Claude API version `2026-10-21`, two pieces are needed. The first is the key's workspace ID, read from `scope.workspace_id` in the Admin API response, which is a real ID for default-workspace keys where `2023-06-01` gave a `null` `workspace_id`. The second is the Default Workspace's own ID to compare against. Getting it takes one call to List Workspaces with `include_default=true`, keeping the workspace named `"Default"`.